**Taking your work before leaving a Claude organization**

Someone about to leave a Claude Team or Enterprise organization may want a record of their work. Their own chats can be downloaded, but artifacts they own come only as links, which may stop opening for them after they leave. The contents of uploaded files are left out altogether. That is the scope of the member data export, which works only when an owner has enabled member exports for the organization.